If a project wants a Claude Fable model that operates a desktop on all three AWS options (Amazon Bedrock, Amazon Bedrock (bedrock-runtime) and Claude Platform on AWS), two versions are listed on each: Claude Fable 5 and Claude Fable 5.1. With them, the computer use tool is also out of beta on the Claude API, on Microsoft Foundry (hosted on Anthropic) and on both the Anthropic managed and Google managed Claude Models on Google Cloud. Only Microsoft Foundry (hosted on Azure) omits these two models.